Prompt caching on Claude Opus 5.5 has three prices, each quoted per million tokens (MTok). A 5-minute cache write costs $5 / MTok, a 1-hour cache write costs $8 / MTok, and a cache read costs $0.20 / MTok. A length threshold also applies, since the minimum cacheable prompt length on Claude Opus 5.5 is 512 tokens.